An effort or model change on the Claude API gets its savings estimate as a range, never as one number. The range comes from the published tradeoff curves on Anthropic's Cost Optimization page, applied to the places where the workload's spend is most concentrated. A single figure would be premature because the change trades cost for intelligence, and how much quality is lost stays unknown until the project's eval runs.